Your own evals decide whether a Claude Fable 5.2 workload should move up, move down, or stay put. If scores survive a step down to `medium`, take the step and spend fewer tokens and less time. If you try `xhigh` or `max`, expect gains that vary from one task to the next. The baseline for both comparisons is `high` effort, where the model delivers most of its capability gain. Effort is the setting for how much the model thinks and how many tokens it uses.